Sprint planning at a bicycle-rental startup has stalled on ordering. The team's damage-report summarizer uses Claude Opus 5.6 on Amazon Bedrock, Anthropic's enterprise safeguards are next on the board, and the first card reads "create storage." One engineer suspects that a different card belongs at the top.

She is right. Ahead of setting up Enterprise Frontier Safeguards (EFS) for Claude Opus 5.6, the team should look into how data retention works for that model on Bedrock. The answer decides whether the storage card survives: once AWS confirms that zero data retention is on for Claude Opus 5.6, no Amazon S3 bucket is needed for that model. Without the confirmation, the usual condition holds, and EFS is live only after the startup connects its own bucket.

EFS on Bedrock is in beta, and other models need their own question to AWS before running without a bucket.